# Lab exercise: complete a parallel tool round trip in Python

**Goal.** Get `claude-opus-5-6` to call several tools in one Claude API response, answer the calls, and print the final text. Set `ANTHROPIC_API_KEY` in your environment first.

**Part 1.** Build a `tools` list with two definitions, each having `name`, `description` and `input_schema`. The tool `get_weather` requires a string `location`, and `get_time` requires a string `timezone`.

**Part 2.** Send a question that should need both tools for two cities, then filter the content for tool calls.

```python
client = Anthropic()
messages = [
    {
        "role": "user",
        "content": "What's the weather in SF and NYC, and what time is it there?",
    }
]
response = client.messages.create(
    model="claude-opus-5-6", max_tokens=1024, messages=messages, tools=tools
)
tool_uses = [block for block in response.content if block.type == "tool_use"]
```

A list longer than one means the calls were parallel. Each block offers `name` and `input` for routing, and `id` for labeling the result.

**Part 3.** Write your own function `simulate(name, tool_input)` that returns a fake string such as `"2:30 PM PST"`. Copy each block's `id` into `tool_use_id`, the field that ties a result to its call.

```python
tool_results = [
    {"type": "tool_result", "tool_use_id": t.id, "content": simulate(t.name, t.input)}
    for t in tool_uses
]
messages.extend(
    [
        {"role": "assistant", "content": response.content},
        {"role": "user", "content": tool_results},
    ]
)
final_response = client.messages.create(
    model="claude-opus-5-6", max_tokens=1024, messages=messages, tools=tools
)
print(next(block.text for block in final_response.content if block.type == "text"))
```

**Check.** All results traveled in one user message, and both requests passed identical `tools`.